**Custom roles in Claude Enterprise organizations**

An organization on the Claude Enterprise plan can decide, member by member, which features people use. The tool for this is the custom role: a set of permissions, each of which grants or restricts a specific capability. Capabilities include chat, Claude Cowork, unified Claude, Claude Code, and web search. A custom role also covers the connectors that the organization has added, such as Slack or Google Drive.

Features are only half of what a custom role can carry. It can also hold admin permissions, which open a particular administrative area, such as billing, identity, or privacy, to a member who is not an Owner. When a role needs everything an Owner can administer, the Owner access permission grants all of an Owner's admin permissions at once.

Custom roles are managed at Organization settings > Roles. Three kinds of people can manage them there:

- Owners
- Primary Owners
- members whose custom role has the Identity & Access permission set to "Can manage"

The third entry means that managing custom roles can itself be delegated through a custom role.

One boundary determines whether any of this takes effect. A custom role applies only to a member whose role is set to "Custom." Members who hold the User, Admin, or Owner role draw their permissions directly from that role, and custom roles play no part for them. A custom role that restricts web search, for example, changes nothing for a member who is still a User.